A Claude skill, the written instructions Claude opens when a job matches, can take its rules from your own work. Give Claude the original and your improved version, such as a poorly written paragraph and your rewrite, and ask: "Can you extrapolate the implicit rules I followed when rewriting this paragraph?" Read the rules, decide whether you agree, and tell Claude which to change, drop or add before the skill is made.